**Someone in our team chat said any Messages API request can be batched unchanged. We warm things up with `max_tokens: 0` and set `fallbacks`. Fine to batch those?**

Your colleague is overstating it, and both of those settings are excluded. Claude's Message Batches API supports most Messages API features, including vision, tools and caching, but a request inside a batch can't do the following:

- set `stream`
- set `speed`
- set `fallbacks`
- set `max_tokens: 0`
- use async tools, meaning the wait tool or a `status` on a `tool_result`

For your case, remove `fallbacks` from anything you batch, and keep the `max_tokens: 0` calls out of batches. Requests that avoid the items above can keep their images, tool definitions and caching when they move over.